**Does a retention setting need to change before calling Claude Fable 5.2?**

The answer turns on the organization's arrangement. Claude Fable 5.2 is a Covered Model, one that requires 30-day data retention unless the organization qualifies for zero data retention with it. The same applies to Claude Fable 5.1 and 5, Claude Mythos 5.2, 5.1 and 5, and Claude Opus 5.6. Nothing has to change for a Claude API organization on standard data retention, since it already meets the requirement. Enabling 30-day retention for a workspace is the route for organizations under legacy zero data retention, known as Legacy ZDR.